**Why Claude may stop picking a rarely used skill by itself**

In Claude Code, a skill you seldom use can remain invocable while Claude becomes less likely to select it unprompted. One explanation is that its description is no longer visible. Claude is shown your skills and their descriptions every turn, and that text has a ceiling measured as a share of the context window. Past the ceiling, Claude Code removes descriptions from the least-used skills and retains all the names. This per-turn list is the skill listing, and `skillListingBudgetFraction` sets its cap.